**Our chat UI has a model dropdown. What happens to prompt caching when someone flips it mid-conversation?**

The cached prefix doesn't carry over, because the Claude API keeps the prompt cache per model. If a user moves from `claude-haiku-5-5` to `claude-opus-5-6` partway through, the next request has a different `model` than the previous one, even when the system prompt, tools and messages are identical.

With cache diagnostics enabled (a `diagnostics` object whose `previous_message_id` holds the last response's `id`), the response reports `cache_miss_reason.type` as `model_changed`. A router, an A/B test or a fallback that selects another model produces the same type. To keep caching effective, hold `model` constant within a cached conversation.